**We run Claude Code in CI, with a fresh container per job. A feature that works fine on my laptop keeps being unavailable in the pipeline, even after hundreds of runs. Why doesn't it ever pick it up?**

If the feature is flag-gated, the fresh container explains it. Claude Code turns certain features on through feature flags that it fetches from Anthropic and saves on the machine for the next start. Your laptop keeps the flags from earlier sessions.

A run that starts in a CI container without those saved flags is a first session, and flag-gated features can be missing in a first session. Since every job starts clean, they can be missing on every run. This holds for any environment that starts without the flags an earlier session saved, not only CI.